**Q: With Y.js in a Zoom App, am I right that I just write to a shared map and the other participants get the value without a separate send call?**

That's correct. In the Y.js CRDT pattern from the Zoom plugin's Collaborate mode guide, in Anthropic's `knowledge-work-plugins` repository, shared state lives in a map taken from `ydoc`, a `Y.Doc` attached to a `WebrtcProvider`. A `set()` on that map syncs to all peers automatically. To react to changes, call `observe()` and read `event.keysChanged`, which reports the keys that changed:

```javascript
const sharedMap = ydoc.getMap('app-state');

// Syncs to all peers automatically
sharedMap.set('counter', (sharedMap.get('counter') || 0) + 1);

sharedMap.observe((event) => {
  event.keysChanged.forEach((key) => {
    console.log(`${key} changed to:`, sharedMap.get(key));
  });
});
```